A researcher running several projects might want Claude to know her working preferences everywhere while keeping each project's specifics under her own control. She can split the job. Project details go into files she maintains in a folder that Claude can open, and her way of working is left to the notes Claude keeps across chats, the feature known as Claude's memory, provided it is turned on.